# Troubleshooting: An MCP Apps Interface Does Not Behave as Expected

MCP Apps is the Model Context Protocol (MCP) extension that lets a server supply an interactive user interface to a host application. The checks below compare an implementation with the design in SEP-1865, the proposal created on 2025-11-21 that introduced the extension.

**Check the URI scheme and the declaration.** In this design, a server's interface is a UI resource. It is declared in advance, and its URI uses the `ui://` scheme. An interface that is not predeclared, or that uses some other scheme, does not match the pattern.

**Check the content type.** HTML is the initial content type, written as `text/html;profile=mcp-app`. The first specification focused on that format and left other formats to future extensions.

**Check that the extension was negotiated.** MCP Apps is an optional, backwards-compatible extension. Clients and servers must negotiate it explicitly with the extension capabilities mechanism, so a correctly declared resource alone does not establish that both sides agreed to use it.

**Check which document the implementation follows.** An implementation can match SEP-1865 exactly and still differ from today's requirements. The proposal has Final status and is kept only as a historical record of what was accepted, so later changes to the protocol are absent from it. When SEP-1865 and the current MCP specification disagree, the specification and its changelog are authoritative.

The full MCP Apps specification is in the `modelcontextprotocol/ext-apps` repository on GitHub, and its Capability Negotiation part covers how the extension is negotiated.